Naming one of your own agents `anthropic.advisor` and listing it as a subagent or workflow agent causes trouble in Claude Managed Agents (beta) whenever the coordinating agent has an advisor turned on: the API answers with a 400 validation error. The name is taken because an enabled `advisor` setting reserves it. Separately, the advisor model itself has no place in `subagents.predefined_agents` or `workflows.predefined_agents`; it is set only by `advisor` in the `multiagent` block, a feature absent from Amazon Bedrock.